# Worked Example: Preparing the Sample Weather Server for the MCP Registry

A developer with no TypeScript Model Context Protocol (MCP) server wants to rehearse publishing to the MCP Registry (in preview) with GitHub-based authentication. In the code below, `my-username` stands for her own username.

She starts by copying `weather-server-typescript` out of the `modelcontextprotocol/quickstart-resources` repository:

```bash
git clone --depth 1 https://github.com/modelcontextprotocol/quickstart-resources.git
cp -r quickstart-resources/weather-server-typescript .
rm -rf quickstart-resources
cd weather-server-typescript
```

The sample's `package.json` is named `mcp-quickstart-ts` and has an empty description. She replaces these with her own details, changes the version, adds a `repository` object and adds `mcpName`. The edited fields read:

```json
"name": "@my-username/mcp-weather-server",
"version": "1.0.1",
"mcpName": "io.github.my-username/weather",
"repository": {
  "type": "git",
  "url": "https://github.com/my-username/mcp-weather-server.git"
},
"description": "An MCP server for weather information.",
```

Two names now appear, and each has its own role. `name` identifies the package on npm, while `mcpName` becomes the server's name in the MCP Registry. Since she will authenticate with GitHub, `mcpName` must begin with `io.github.my-username/`, using her GitHub username.

With `mcpName` already in place, she installs dependencies, builds the distribution files and releases the package:

```bash
npm install
npm run build
npm adduser   # only if authentication to npm is necessary
npm publish --access public
```

Once the package is on npm, she can move on to publishing the server's metadata to the Registry.